Section 6.3 of the NIH-FDA clinical trial protocol template, found in the clinical-trial-protocol skill of Anthropic's anthropics/healthcare repository, asks for an explanation whenever blinding is considered unnecessary to reduce bias for some or all observations. Its two examples are a random-zero sphygmomanometer, which eliminates possible observer bias in reading blood pressure, and Holter tapes, often read by automated systems that are presumably immune to observer bias. When blinding is desirable but not feasible, the protocol should discuss the reasons and implications.